**Q: Where's the setting to turn on RAG in my Claude project?**

You don't need one. Retrieval augmented generation (RAG), the mode in which Claude searches a project's uploaded documents instead of loading them all at once, activates automatically. No setup or configuration is required.

The trigger is size. RAG switches on when your project's knowledge approaches or exceeds the context window limit, which is the cap on how much content Claude can load at once. When that happens, a visual indicator shows that the project is RAG-enabled, so you can tell which mode you're in. This applies to paid Claude plans: Pro, Max, Ultra, Team, and Enterprise.